An amateur astronomy club wants its members' observing notes converted into uniform log entries. The volunteer building the tool knows Rust but is staring at an empty `main.rs`.

Structured outputs on the Claude API fits, because it makes the response follow a JSON schema sent with the request. With the Claude Rust SDK, the program runs in an async `main` marked `#[tokio::main]` that returns `anthropic::Result<()>`. `Client::from_env()?` supplies the client, and `MessageParam::user(prompt)` creates the user turn. The imports are `anthropic::Client`, the request types under `anthropic::types::messages`, and `serde_json::{Value, json}`.

```rust
use anthropic::{
    Client,
    types::messages::{JsonOutputFormat, MessageCreateParams, MessageParam, Model, OutputConfig},
};
use serde_json::{Value, json};

#[tokio::main]
async fn main() -> anthropic::Result<()> {
    let client = Client::from_env()?;

    let format = JsonOutputFormat::new(json!({
        "type": "object",
        "properties": {
            "target": { "type": "string" },
            "clear_sky": { "type": "boolean" },
        },
        "required": ["target", "clear_sky"],
        "additionalProperties": false,
    }));

    let prompt = "Log this: watched Saturn tonight, no clouds at all.";
    let params = MessageCreateParams::builder()
        .model(Model::ClaudeOpus5_6)
        .max_tokens(1024)
        .messages([MessageParam::user(prompt)])
        .output_config(OutputConfig::new().format(format))
        .build();
    let response = client.messages().create(params).await?;

    let entry: Value = response.parse_output()?;
    println!("{entry:#}");
    Ok(())
}
```